The redirect URI `http://127.0.0.1/callback`, with no port, is the one to register in Microsoft Entra for system-browser gateway sign-in from Claude Desktop on 3P. With other identity providers, the administrator registers the form that includes a port, `http://127.0.0.1:<port>/callback`. This registration goes with the `browser` value of `inferenceGatewayOidcAuthFlow`, a deprecated key that still works and has no end date.